An onboarding specialist at an agency received a new client's encryption key details before the client's record was set up. Her plan is to register the key with the Claude API today and link it to the client next week.

That order does not work. On `POST /v1/organizations/external_keys`, which creates an external key config, the `user_profile_id` parameter names a user profile, the record that represents one of your customers. It should be omitted only for your organization's own key, never for a customer's. A key created without it can only be attached to a Workspace that has no user profile, which rules out a Workspace carrying the client's profile. A user profile also can't be added to the key afterward. She should wait until the client's user profile exists and then pass its ID as `user_profile_id` in the create request.